Members of a community book club meet in a custom video app, and one of them wants spoken words to appear on screen as text. The volunteer developer who built the app with the Zoom Video SDK for Web needs a way to turn that on and to show who said what.

Live transcription covers this. The Zoom plugin's Video SDK reference shows a dedicated client, obtained with `client.getLiveTranscriptionClient()`, that starts and stops it. The captions themselves arrive on the main client through the `caption-message` event, whose payload carries the speaker's `displayName` and the `text`.

```javascript
const transcriptionClient = client.getLiveTranscriptionClient();

await transcriptionClient.startLiveTranscription();

client.on('caption-message', (payload) => {
  console.log(`${payload.displayName}: ${payload.text}`);
});

await transcriptionClient.stopLiveTranscription();
```

The developer can put that same name and text into the page wherever the captions should show.